The Claude Security Plugin's GitHub Action runs on Google Cloud from a workflow that adds `id-token: write` to `permissions` and signs in with `google-github-actions/auth@v2`. The step's condition skips external branches such as forks. `GCP_WORKLOAD_IDENTITY_PROVIDER` holds the provider's full resource name, and `GCP_SERVICE_ACCOUNT` holds the account's email address.

```yaml
      - uses: google-github-actions/auth@v2
        if: github.event.pull_request.head.repo.full_name == github.repository || !github.event.pull_request
        with:
          workload_identity_provider: ${{ vars.GCP_WORKLOAD_IDENTITY_PROVIDER }}
          service_account: ${{ vars.GCP_SERVICE_ACCOUNT }}

      - id: claude-security
        uses: anthropics/claude-plugins-official/plugins/claude-security
        with:
          use_vertex: "true"
          vertex_project_id: your-project-id
          vertex_region: global
          default_sonnet_model: claude-sonnet-5
          default_opus_model: claude-opus-4-8
```